A lawyer juggling several matters wants each contract grid saved with the matter it belongs to. The `tabular-review` skill in the `corporate-legal` plugin (Anthropic's `anthropics/claude-for-legal` repository) checks `## Matter workspaces` in the practice-level CLAUDE.md to decide how to proceed.

When `Enabled` is `✗`, the default for in-house users, the skill uses practice-level context. When workspaces are enabled but no matter is active, it asks which matter applies, inviting the user to say `practice-level` or run:

```
/corporate-legal:matter-workspace switch <slug>
```

With a matter active, it loads that matter's `matter.md` for context and overrides, and writes outputs to:

```
~/.claude/plugins/config/claude-for-legal/corporate-legal/matters/<matter-slug>/
```

The skill is instructed never to read another matter's files unless `Cross-matter context` is `on`.